`replyToMode`, a key in the `access.json` file of the Telegram plugin for Claude Code, controls threading on chunked replies, meaning long responses that are split into several messages. It takes one of three values. `first`, the default, threads only the first chunk under the inbound message, `all` threads every chunk, and `off` sends all chunks standalone.

```jsonc
"replyToMode": "first"
```